Some removals from a Claude IP allowlist are final: once a range that exceeds the allowlist limits has been dropped, adding it again isn't possible. A write through the Admin API (beta) also removes any range that it omits, so confirming a route back in belongs ahead of the very first write. The way to confirm it is to read the list and look inside the `enforcement` object of the response, at the field named `admin_access`.